**How do I get Claude Cowork to do my week-ahead briefing automatically, so it's waiting before Monday?**

Use a scheduled task. Either ask Claude to set one up or open Scheduled in the sidebar. With the `/start` skill from the Productivity plugin, customized to your preferences, the request can read:

```
Set up a scheduled task: run /start every Sunday at 5:00pm, create a Week-of-<next-monday> folder under Planning, and write the week-ahead doc and per-meeting agendas there.
```

An example task of this kind, named "Week-ahead chief of staff", runs `/start` against Calendar, Slack, Gmail and Drive every Sunday at 5:00pm. Each run writes the briefing and agendas into a fresh Week-of folder.